As soon as the `messages` of a Claude Messages API request contain a `tool_result` with `status` set to `running`, or a later result for the same call, that request must list the wait tool in `tools`. Adding it only at that point would alter the `tools` array partway through the conversation. To avoid this, include `wait_20261101`, named `wait`, starting with the conversation's very first request.

```json
{
  "type": "wait_20261101",
  "name": "wait"
}
```